# How to pin a Claude Managed Agents agent to US inference (Python)

Claude Managed Agents is in beta. An agent's inference geo, the geography where its model requests are served, can be fixed with a pin. Without one, every request uses the workspace default that is in force when the request is served.

**1. Pass `model` as an object.** Put `inference_geo` beside `id`, with either `"us"` or `"global"` as the value. With the Python SDK and a configured `client`:

```python
agent = client.beta.agents.create(
    name="Geo-pinned assistant",
    model={
        "id": "claude-opus-5-6",
        "inference_geo": "us",
    },
    system="You are a helpful assistant.",
)

print(f"Inference geo: {agent.model.inference_geo}")
```

**2. Confirm the result.** The response returns the pin inside the agent's model object, which Python exposes as `agent.model.inference_geo`.

**3. Align any agents that it delegates to.** The `multiagent` field lets an agent hand work to other agents. Both `subagents` and `workflows` in that configuration carry a `predefined_agents` list. Either the agent and all listed agents pin one and the same geo, or none of them has a pin. An agent pinned to `"us"` therefore needs every listed agent pinned to `"us"` too.

**4. Keep the workspace list in view.** The workspace has an `allowed_inference_geos` list, and the API compares the pin with it at three moments: when the pin is set, when a session is created from the agent, and on each turn of that session. Should the list later stop allowing the pinned value, the agent can no longer start sessions, and sessions that are already running refuse further turns. Having been allowed at step 1 gives the pin no exemption, because workspaces depend on these checks for compliance and data residency.

On Amazon Bedrock, parts of agent setup work differently.